**Whose bill is this going on?**

A consultant works in AWS accounts for three different clients from one laptop. Before sending requests to Claude for a furniture retailer, she wants proof that the charges won't land on another client.

Usage of Claude in Amazon Bedrock goes on the AWS bill, so the account she's signed in to matters. One AWS CLI command shows it:

```bash
aws sts get-caller-identity
```

Two fields in the output answer her question. `Account` should be the ID of the retailer's AWS account. `Arn` is AWS's full name for the role she's signed in as, and it should include the name of the role she picked. A role is a set of permissions in an AWS account.

If either value is wrong, she runs `aws configure sso` again and picks the right account and role. After her first request, she repeats the check in the same terminal.